Refresh token rotation is a Zoom OAuth behavior described in the oauth skill of the Zoom plugin, a partner-built plugin in Anthropic's knowledge-work-plugins repository. A refresh token is what an app uses to get a new access token without user re-authorization. Under rotation, every refresh returns a new refresh token and the one just used becomes invalid, so the skill says always to save the new one.